The minimum cacheable prompt length on Claude Opus 4.8 (`claude-opus-4-8`) was 1,024 tokens when the model launched on May 28, 2026. This figure is the smallest prompt size that prompt caching accepts for caching on that model. It was lower than the corresponding minimum on Claude Opus 4.7, so Claude Opus 4.8 could cache shorter prompts than the earlier model could.